# Glossary: Insurance Terms and Assure Layers in the DXC Case Study

These terms appear in Anthropic's customer case study on DXC Technology, whose Assure orchestration platform runs Claude for insurance work.

**Underwriting.** This is the decision on whether to take a risk and at what price. DXC's Bill Pieroni, Global AI, Strategy & Growth Executive, named it one of two decisions that drive 100% of the value insurance creates.

**Claims.** The second decision covers what to pay and when. By Pieroni's estimate, human judgment rather than structured rules accounts for 70% of the two kinds of decision, and he said an average carrier makes millions of them in less than an hour.

**Claim severity.** Time is one of its key drivers. The case study says slower-settling claims cost more, even adjusted for type. A mishandled claim is also one of only two reasons it gives for customers leaving a carrier, the other being a price rise of more than 10% in a year. Property and casualty carriers face this on long-term margins of 1%.

**Document intelligence.** One of Assure's four layers, it reads and structures what comes in.

**Workflow orchestration.** This layer moves decisions to the right people.

**Smart apps.** Each is a purpose-built agent for a single job, which lets clients start small, prove value and scale.

**First notice of loss.** This job arises when an accident is reported, and it's one example of work given to a smart app.

**Reserving.** The term means setting money aside for a claim, another smart app job.

**Compliance.** Assure's fourth layer was built for an industry covering more than 200 countries and territories.